"Prefer evening slots" was supposed to guide a clinic-scheduling agent until the receptionist typed again. The agent, running Claude Fable 5.2 on the Claude API, checked three calendars through tool calls, and the note was gone after the first result came back. It had been sent as a turn-scoped system message under the beta `mid-conversation-system-clear-at-2026-08-21`:

```json
{"role": "system", "clear_at": "next_user_message", "content": "Prefer evening slots."}
```

"Next user message" does not mean the next thing a person types. A user message that holds only `tool_result` blocks counts too, and it clears the reminder. To cover a later step, append a new copy after that step's `tool_result` message and leave the cleared copies in the history unchanged. On Sonnet 5.5, do not send a reminder, in any form, after every tool result.